**When to unlock the seating chart**

An event-planning app locks a conference's seating chart while an agent reshuffles two thousand guests. The developer releases the lock as soon as activity pauses. Planners start editing, the job picks up again, and the two sets of changes collide.

Claude Managed Agents (beta) has a precise term for the span the lock should cover. A workflow run, the background execution of a program the agent wrote to run many agents, is **open** from its `workflow_run.created` event until its `workflow_run.status_ended` event. Whether it's running or idle (paused) in between makes no difference.

With events parsed as JSON in Python:

```python
if event["type"] == "workflow_run.created":
    locks.add(event["workflow_run_id"])
elif event["type"] == "workflow_run.status_ended":
    locks.discard(event["workflow_run_id"])
```

`workflow_run.status_idle` leaves the lock alone. A session can have several runs open at once, so unlock only when the set is empty.